**Version and drift checks in the Zoom plugin's Contact Center runbook**

The Contact Center 5-Minute Preflight Runbook, in the Zoom plugin of Anthropic's knowledge-work-plugins repository, includes a step on SDK versions and drift. It states that Zoom enforces minimum SDK versions on a quarterly schedule: the first weekend of February, May, August and November. Because naming and signatures can drift, the runbook tells developers to re-check the docs and the changelog before a release.